A film festival's agent should upload screener files to storage that authenticates with AWS SigV4. The developer plans to keep the secret key in the same place as the festival's other service keys, and wonders whether enabling more request locations would make it work.

It wouldn't. An `environment_variable` vault credential in Claude Managed Agents (beta) stores the secret in the sandbox as an opaque placeholder and swaps in the real value only at egress. A signing client calculates its signature inside the sandbox, so its input is the placeholder, and the resulting signature is invalid. The `injection_location` setting only chooses headers or body for substitution and has no effect on that calculation.

This credential type fits clients that send the secret value verbatim in an outbound request. The festival's header-based API keys qualify; the SigV4 client and other clients that derive a request signature from the secret don't.